The `fallbacks` parameter raises an error whenever the request carrying it is sent from a Claude SDK client configured with client-side fallback, the beta middleware that retries refused Messages API requests on models you list. An app that needs both keeps a second client without middleware and uses it for every request that sets `fallbacks`. In the Python SDK:

```python
from anthropic import Anthropic, BetaRefusalFallbackMiddleware

retrying_client = Anthropic(
    middleware=[BetaRefusalFallbackMiddleware([{"model": "claude-opus-4-8"}])],
)
plain_client = Anthropic()  # send requests that set fallbacks from here
```